**Q: What on my own web page or server setup could interfere with an embedded Zoom meeting, apart from my join code?**

The Meeting SDK preflight runbook in the partner-built Zoom plugin (Anthropic's knowledge-work-plugins repository) lists three browser and security prerequisites for the Zoom Meeting SDK.

First, if the app uses advanced media features, validate the cross-origin isolation setup (COOP/COEP) when it is required. That check is conditional and applies only in those cases. Second, avoid global CSS resets that break Zoom UI layouts. Third, make sure page overlays or z-index values do not hide the meeting container, the element in which the meeting is shown.